An IT engineer at a logistics firm has spent an afternoon suspecting the office firewall. His Windows Zoom bot times out while signing in, even though he has confirmed that its token is valid, and none of his event handlers ever print a line. The partner-built Zoom plugin's skill for the Zoom Meeting SDK for Windows lists these as symptoms of a missing Windows message loop: authentication timeout even with a valid JWT, meeting join timeout, and no callback events firing. The skill warns that this "Appears like network/auth issue but it's a message loop issue." The SDK queues its callbacks as Windows messages, and without `PeekMessage()` they are never retrieved or dispatched. The fix is to add the loop to `main()`, repeatedly calling `PeekMessage(&msg, NULL, 0, 0, PM_REMOVE)` and passing each message to `TranslateMessage(&msg)` and `DispatchMessage(&msg)`.